Out of habit, a developer at a cheese cooperative is about to make a world-writable folder so that her containers can save files on the host. For a Claude Enterprise MCP tunnel on Docker Compose, the reference deployment creates the `data` folder with narrow access. From the deployment directory, she runs:

```bash
sudo install -d -m 0700 -o 65532 -g 65532 data
```

The mode is `0700`, and both the owner and the group are `65532`. Those IDs match the identity that the stack's containers run under, set by `user: "65532:65532"` in `docker-compose.yaml`.

The `setup` service, which is the stack's setup component, writes into this folder. It mounts the folder with `./data:/data`, and the `--output=dir:/data` argument sends its output there. The command needs `sudo`, which is among the deployment's prerequisites.